`HKLM\SOFTWARE\Policies\Claude` holds machine policy for Claude Desktop on third-party (3P) on Windows. When machine policy is present there, the app ignores configuration in `HKCU\SOFTWARE\Policies\Claude`, and it can show the standard claude.ai sign-in screen instead of the home screen. A `REG_EXPAND_SZ` value under the `HKLM` key counts as machine policy even though the app can't read the value. In that case `reg query` shows the value while the app reports the managed configuration as invalid or absent.